**Q: I assumed that re-enabling a Claude API key would print the whole key again. The sample output has something with dots in the middle instead. What is that?**

That is the `partial_key_hint` field, a shortened form of the key. The example response of the Enable API Key endpoint (`POST /v1/organizations/api_keys/{api_key_id}/enable`, beta organization API) shows the key this way:

```json
"partial_key_hint": "sk-ant-api03-R2D...igAA"
```

The hint has a beginning and an ending portion with an ellipsis between them. No field in the example response holds the complete key string. Alongside the hint, the example gives the key's `id` (`apikey_01BcDeFgHjKmNpQrStUvWxYz`) and `name` (`Developer Key`), and a `status` of `active`, since the endpoint's job is to turn a disabled key back on.